List Skill Versions is the Claude API endpoint that lists the versions of one skill. Its method is GET, and the skill whose versions are wanted is identified by the `skill_id` path parameter.

```
GET /v1/skills/{skill_id}/versions
```

This endpoint shares its path with Create Skill Version, which uses POST. It differs from Get Skill Version, whose path carries an extra `{version}` segment and retrieves a single version.